Catch limits change often, so a fishing fleet operator has Claude summarize each new fisheries ruling for its counsel. One summary states the season dates and quota perfectly but cites the wrong regulation. Another cites everything properly and gets a date wrong. The review form logs both as "error," and the developer cannot tell what to fix.

Two separate success criteria describe the accuracy of Claude's legal summaries. Factual correctness asks whether the summary accurately represents the document's facts, legal concepts and key points. Legal precision asks whether terminology and references to statutes, case law or regulations are correct and aligned with legal standards.

Under that split, the first summary passes factual correctness and fails legal precision, and the second does the reverse. The developer gives each criterion its own field on the form so that counsel records which kind of mistake occurred.